# Configuration review: a draft Google service-account connector for Claude Tag

A colleague has filled in the **Custom connector** form, reached through **Organization settings > Claude Tag > Claude's connectors** and **Add**, and asks for a review before clicking **Connect**. The goal is for Claude to read Google Drive in a few engineering channels, with no use of Cloud Storage.

```text
Name:                            Google Workspace
Credential type:                 GCP access token (with Service Account Key)
GCP service account key (JSON):  key file from Google Cloud Console
Scopes (optional):               https://www.googleapis.com/auth/drive.readonly
Subject (optional):              (empty)
Allowed websites:                *.googleapis.com
```

**Name, credential type, and key.** These are correct for the service-account route.

**Subject.** Fill it in. The field is labelled optional, but it should be set for Workspace data, meaning Drive, Calendar, Gmail, and Docs. Its value is a user email that gets impersonated via domain-wide delegation.

**Allowed websites.** `*.googleapis.com` is the standard entry, yet it covers Cloud Storage as well. In channels where this connector is on, signed URLs and downloads of large Go modules can fail as a result. Since Claude doesn't need this connector for Cloud Storage, replace the wildcard with the Google API hosts that it does need.

**Delegation.** Confirm that the service account's domain-wide delegation entry in the Google Admin console includes the `drive.readonly` scope. Should a requested scope be absent, Google refuses the token request, and Claude reports HTTP 502 with a reason starting `injection failed ("<connection name>")`.

**Reach.** Only a few channels are wanted, so hold off on **Connect**. If this is the first credential for the service added from the **Claude's connectors** tab, saving turns it on in every workspace and channel. Look into where a new connector applies first.